Grace runs desktop IT for an agency on a DoD tenant and is configuring the Microsoft Foundry inference provider in Claude Desktop on 3P. Switching from the native account picker to the system browser solved the tenant mismatch for her LLM gateway, so she plans to change `inferenceFoundryAuthFlow` away from `broker` and try the same trick.

It won't move the sign-in to her tenant's host. GCC High and DoD tenants sign in at `login.microsoftonline.us`. For Foundry, the OS identity broker (the operating system's built-in Microsoft sign-in component) is asked to sign in at `login.microsoftonline.com`, and the device-code and browser flows use that same host. Whichever of the three flows Grace picks, the host stays `login.microsoftonline.com`.

The system-browser setup for GCC High and DoD tenants covers managed MCP servers, gateway, Amazon Bedrock, and Workforce Identity sign-in.